Claude Desktop installs on macOS and Windows from a downloaded file. The steps are:

1. Pick the version for the operating system: find macOS or Windows and click "Download."
2. When the download finishes, open the file to complete installation.
3. Launch Claude from the Applications folder on a Mac, or from the Start menu on Windows.
4. Sign in with a Claude account.

The app requires macOS 13 (Ventura) or higher, or Windows 10 or higher.